**Worked example: adding the weather report to an On-Call Kit channel**

Suppose a team running Anthropic's On-Call Kit (anthropics/oncall-kit) has relied on the default, status on demand in Slack, and now wants a standing page covering open incidents, build health, merge-queue stats and deploy lag. It installs the optional `weather` skill and routine.

**Sorting the pieces.** The kit's rule of thumb says that anything deciding when or where is a routine, and anything deciding how, which you would want reviewed first, is a file. The weather routine is a scheduled instruction in the Slack channel, and anyone there can change it by saying so. The skill sits in `skills/`, where Claude may propose edits and humans change it by pull request.

**A quiet morning.** Each cycle opens with a quick check of whether a report is due, which is hourly when things are quiet, and exits if not. With no defined event, the channel gets no post.

**Trunk is blocked.** That is a defined event, so a post appears; the full report is on its one linkable page. The other triggers are trunk clearing, a new incident, a crossed health tier, a changed incident status, severity or ETA, and a staleness check-in. While a page-severity incident is open, reports become frequent, though re-investigating and posting every cycle stays out of scope. Readers act on the mood: sunny means merge freely, partly cloudy means some drag but still moving, overcast means expect delays, and stormy means hold and read the report.

**Afterward.** Claude appends directly to the memory files `lessons.md` and `paging-log.md`, which humans prune. An engineer who wants a different paging threshold opens a pull request on `ONCALL.md`, because thresholds are policy, live in git and are changed by humans only.